Shell pipelines are optional when a GitHub Actions job collects the identity token that Workload Identity Federation exchanges for a short-lived Anthropic access token. In a job granted `id-token: write`, JavaScript gets the same JWT and can write it to `/tmp/gha-jwt`:

```javascript
const fs = require('fs');
const token = await core.getIDToken('https://api.anthropic.com');
fs.writeFileSync('/tmp/gha-jwt', token);
```

The argument to `core.getIDToken` is the audience. This code goes in the `script` input of a step that uses `actions/github-script`, for example `actions/github-script@v8`.